"If the call goes through, the customer is registered." A developer of a restaurant-menu description tool put that assumption in the onboarding flow: send Claude one tiny prompt with the new customer's identifier and mark the setup complete on success.

The identifier is a user profile ID, which attributes a request to an end customer, and the check proves less than intended. Claude Models on Google Cloud (Google managed) rejects a malformed ID with a `400`, as does Amazon Bedrock on the requests that can carry a user profile ID. Both can also refuse requests for a profile with an open restriction or ban. On neither platform does a successful response confirm that the ID matches one of your user profiles.

Drop the probe. Mark setup complete based on having created the user profile, send only IDs you created, and send them from linked accounts and projects.